**Q: A colleague told me the Zoom Video SDK REST API has its own telephone report, next to the daily usage one. Is that true, and what is it called?**

Your colleague is correct. The telephone report is retrieved with `GET /videosdk/report/telephone`, and the operation ID is `vsdkReportTelephone`. It shares the `/videosdk/report/` prefix and the Video SDK Reports tag with the daily usage report at `/videosdk/report/daily`. The full URL is:

```
GET https://api.zoom.us/v2/videosdk/report/telephone
```

In the Video SDK endpoint inventory kept by the partner-built Zoom plugin for Claude (anthropics/knowledge-work-plugins, rest-api skill), the summary for this operation is "Get telephone report".